**Keeping new columns linked to assumptions**

Static numbers in a column have to be updated by hand whenever an assumption moves. Formulas that point at the assumption cells recalculate on their own, and they can treat rows differently depending on something like department or job level. A user who describes a calculation in plain language gets this second kind of column from Claude for Excel, Claude's spreadsheet sidebar on any paid plan, since what it enters are live Excel formulas.